**Portability note: taking tool search from one platform to another**

A team that has built an agent on the Claude API with the tool search tool, the server-side tool through which Claude finds and loads tool definitions on demand, may later need to serve the same agent elsewhere. Three things deserve a check before the move: the platform, the API used on that platform, and the model.

| Platform | Status of tool search |
|---|---|
| Claude API | Stable |
| Amazon Bedrock | Stable |
| Amazon Bedrock (bedrock-runtime) | Stable, through the InvokeModel API only |
| Claude Platform on AWS | Stable |
| Claude Models on Google Cloud (Anthropic managed) | Stable |
| Claude Models on Google Cloud (Google managed) | Stable |
| Microsoft Foundry | Stable |

The third row holds the one exception. On bedrock-runtime the Converse API does not offer tool search, so an integration built on Converse has to call InvokeModel to use the feature.

Model support spans several generations. Among the supported models are `claude-fable-5-2`, `claude-mythos-5-2`, `claude-opus-5-6`, `claude-sonnet-5-6` and `claude-haiku-5-5`. Older deployments are covered as well, for instance those on `claude-opus-4-8`, `claude-sonnet-4-6`, `claude-opus-4-5-20251101` or `claude-haiku-4-5-20251001`.

As for data handling, tool search is a server-side tool that Anthropic runs. Each call searches the tool definitions of that request in memory, and nothing is retained once the response is complete. The feature counts as eligible for zero data retention (ZDR), subject to restrictions on Covered Models.